Taking a Sandbox out of a warm pool is one of two ways `cma-dispatcher` provides a pod for a Claude Managed Agents session on Kubernetes. A SandboxClaim does the checkout, the pod presents a projected service-account token, and a Kubernetes TokenReview confirms that token for the dispatcher. This claim path is selected with `-claim-mode sandbox_claim`, or in the environment:

```sh
CMA_DISPATCHER_CLAIM_MODE=sandbox_claim
```

No setting is needed under `agents.x-k8s.io` version `v1beta1`, where the claim path is already the default. Version `v1alpha1` refuses the value and defaults to `direct` instead.